**Q: I'm reading about how Delivery Hero brought its engineering teams together, and I don't quite get why it was such a struggle. Weren't they all one company already?**

They were one group, but a group assembled from many local brands, many of which had been independent startups before being acquired. For years those brands ran with near-total autonomy over technical decisions. When Delivery Hero began centralizing around 2021, every team had different build systems, different infrastructure setups and deeply held preferences about them. In the Claude case study on Delivery Hero, Rodrigue Schäfer, the company's Vice President of Platform, described engineers' attachment to whatever they already have. He said: "Convincing everybody that a global developer platform might be a good idea took around a year and a half."